**Q: My understanding is that the Claude Code GitHub Action only wakes up when a person tags it. So it can't run unattended, right?**

It can. The Claude Code GitHub Action (`claude-code-action`) supports two kinds of trigger, and only one of them depends on someone writing a comment.

The first is a mention. Write `@claude` in a comment on a pull request or an issue, and Claude can analyze the code, implement changes, and push commits.

The second is a prompt. You give the action a prompt in your workflow, and it runs that prompt automatically on any GitHub event, with no mention needed. Use mentions for on-demand requests such as fixing a bug from a comment, and use a prompt for tasks that you want automated.